A security research firm runs a malware triage assistant on Claude Mythos 5.1. A second model gives the main one advice on hard samples, and the team wants to upgrade without breaking that pairing.

Claude Mythos 5.2 is available only to organizations verified through Anthropic's verification programs, so the firm confirms access first. The upgrade starts with the model ID:

```python
model = "claude-mythos-5-1"  # Before
model = "claude-mythos-5-2"  # After
```

The pairing uses the advisor tool, which is in beta. The model doing the work is the executor, and the advisor has a `model` setting of its own. When Claude Mythos 5.2 is the executor, that setting must be `claude-mythos-5-2` or `claude-fable-5-2`. An advisor left on Claude Mythos 5.1 or Claude Fable 5.1 returns a 400 error, so both names change together.